`date-and-load.md` is a reference file in the `quote-build` skill of Anthropic's Claude for Manufacturing plugin, kept in the GitHub repository anthropics/claude-plugins-official. It covers checking the promised delivery date on a quote against the shop. The file instructs Claude to read the plant's planning or schedule export and answer a single question: "given what is already committed, can this job be delivered by the requested date?"